**Limits of fit for the advisor tool**

Not every workload benefits equally from the advisor tool, the beta Claude Platform feature that lets a lower-cost executor model consult a higher-intelligence advisor model. It is a weaker fit in three cases. Single-turn Q&A leaves nothing to plan. Pure pass-through model pickers already let users choose their own cost and quality tradeoff. Finally, some workloads genuinely require the advisor model's full capability on every turn, so occasional advice to a cheaper executor suits them less.